`send_audio` is the method of the example `AssemblyAIClient` class that transmits meeting audio to AssemblyAI in the Zoom plugin's Linux transcription bot guide (anthropics/knowledge-work-plugins). The guide states that AssemblyAI expects base64-encoded audio. The method therefore encodes the PCM buffer, places the result in a JSON object under the key `audio_data`, and sends it over the WebSocket.

```cpp
void send_audio(char* buffer, size_t len, uint32_t sample_rate, uint32_t channels) {
    std::string encoded = base64_encode((unsigned char*)buffer, len);
    json audio_data = {
        {"audio_data", encoded}
    };
    ws.send(audio_data.dump());
}
```